Claude can help a presenter articulate complex concepts using clear language and relevant analogies. To get that help while preparing a research presentation in Claude.ai, the user tells Claude which parts of their own research they find hard to explain clearly. Claude Academy's "Turn research into presentations" use case recommends this under the tip "Start with what you can't explain."